Training and reference data that stay relevant, representative and free from bias are the aim of data governance for a high-risk life sciences AI system. A companion obligation calls for assessments and mitigations that are documented throughout the system's lifecycle, held within a risk management system. Anthropic's Enterprise AI Transformation Guide for Life Sciences lists both among the requirements triggered when the EU AI Act classifies a system as "high-risk."